**Do only paying Claude subscribers get the "Continue with Claude" choice for my connector? And what happens if somebody quits halfway through?**

Free users get it too. On the Free, Pro, Max, and Ultra plans, Claude shows the **How do you want to sign in?** dialog box when the person adds your MCP connector. If their first sign-in is left unfinished, the dialog box appears again when they retry it, so they can still choose between **Continue with Claude** and **Use a different login**.

This holds on claude.ai, including in a phone's browser, and in Claude Desktop. The Claude mobile apps don't show the dialog box on any plan. Sign-in with Claude for connectors is in beta and is for remote connectors with a Verified directory listing.